A customer support lead receives a message from someone asking for the personal data held about them, and she needs to know how long a reply may take. Such a message is a DSAR, a data subject access request.

The Privacy Currency Watch file in the privacy-legal plugin of Anthropic's claude-for-legal repository, last verified on 2026-05-10, gives two timelines. Under California's CCPA, the window is 45 days, plus a 45-day extension with notice. Under GDPR, it is 1 month, plus a 2-month extension. Other US states vary, so the file says to verify the specific state's window, and it warns that the plugin's defaults may be out of date for the newest states. If a state other than California governs the request, she cannot assume the 45-day figure applies.